Parenthetical descriptors are required on every Key Relationships entry in the Sales/BD template of the S&P Global plugin's tear-sheet skill. An entry gives the name, the type of relationship, and a short explanation in parentheses, as in the template's illustrative example:

"AWS — vendor (primary cloud infrastructure)"

The stated reason is that the sales rep reading the tear sheet, a briefing prepared before a client meeting, should understand what the relationship means and not just who it is with.